On a whiteboard, the architect of a customer-onboarding agent has drawn a loop: catch the fast model's request for help, call a stronger model, paste the answer back, and send another request. He asks how much of this his service has to own.

With Claude Platform's advisor tool (beta, header `advisor-tool-2026-03-01`, type `advisor_20260301`), almost none. When the executor model doing the task calls the tool, Anthropic runs the advisor model server-side in a separate inference pass, giving it the executor's transcript as quoted context. The advice returns to the executor as an `advisor_tool_result` block, and the executor keeps generating with that advice in hand.

The whole sequence fits inside one `/v1/messages` request, without extra round trips from his service. One case still needs his code: a turn can pause mid-call, and he resumes it with a follow-up request.